**Q: I want to retire an old Managed Agents environment, but some sessions are still using it. I figured archive and delete were basically the same thing. Which should my Ruby script call?**

They behave differently, and archiving fits your situation. An archived environment becomes read-only, and the sessions that already use it continue. Deletion has a precondition: it works only when no sessions reference the environment.

```ruby
# Read-only from now on; existing sessions continue
client.beta.environments.archive(environment.id)

# Works only if no sessions reference the environment
client.beta.environments.delete(environment.id)
```

Since your sessions still point at this environment, `delete` is not available for it right now, whereas `archive` lets their work carry on. Each Ruby SDK method takes the environment ID as its argument.